The `search_result` schema in the Claude API, used for content Claude can cite, has six fields. Required: `type` (the string `"search_result"`), `source` (string), `title` (string) and `content` (array of text blocks). Optional: `citations` and `cache_control`, both objects. A block using all six looks like this:

```json
{
  "type": "search_result",
  "source": "https://docs.company.com/product-guide",
  "title": "Product Configuration Guide",
  "content": [{"type": "text", "text": "The default timeout is 30 seconds."}],
  "citations": {"enabled": true},
  "cache_control": {"type": "ephemeral"}
}
```